The `cease-desist` skill of the `ip-legal` plugin (`anthropics/claude-for-legal`) works from an assumed jurisdiction: the one declared in the matter, or the `Registered in:` footprint in the user's practice profile. If the infringing conduct, the counterparty or the forum is somewhere else, the skill tells Claude to flag that before drafting the cease-and-desist letter, because the draft may not apply as written.